Kwame maintains hundreds of equipment manuals for a manufacturer. He wants technicians to ask questions and have Claude, running on Amazon Bedrock, answer from the relevant passages. His workaround is to hunt for the right pages himself and paste them in.

His problem falls under Retrieval Augmented Generation (RAG), which has its own module in the Claude Academy course "Claude with Amazon Bedrock". Following an introductory lesson, the "Retrieval Augmented Generation" module teaches text chunking strategies, text embeddings, the full RAG flow and implementing that flow. It then moves to BM25 lexical search, a multi-search RAG pipeline, reranking results and contextual retrieval.

Kwame can start with chunking, which concerns dividing his manuals into pieces, continue through the implementation lesson, and then study the later search and reranking lessons. The module comes right after Tool use and ends with a quiz.